A trail-race organizer has a file of her course route. She wants it drawn in a clear color, with markers at the aid stations, a shaded area for parking, and a version her volunteers can look at.

Each step matches something the Felt Maps plugin's marketplace listing says Claude can do through the Felt MCP server, the link between Claude and the Felt mapping platform. Claude can upload files, which brings the route in. It can build and style map layers with Felt Style Language, abbreviated FSL, which covers the look of the course. It can manage annotations like pins and polygons: pins suit the aid stations, and a polygon suits the parking area. Finally, it can share maps, which is how the finished course map gets to the volunteers.